Epiq Discover's listing in the Claude marketplace includes these tools for projects, files and folders on the Epiq Discover eDiscovery platform:

```
list_projects
create_project
get_project_overview
list_custodians_and_sources
list_fields
browse_files
manage_files
manage_folders
delete_file
```

Two of them, `create_project` and `delete_file`, are classed as destructive and require human approval. All of them run as the authenticated user, with results scoped to that user's permissions.